**Is there a way to let Claude see code that's indexed in Sourcegraph? I'm new to all this and don't know what to search for.**

Yes. Look for the Sourcegraph connector, which is listed in the Claude marketplace on claude.com. It connects Claude to Sourcegraph's code intelligence APIs, the interfaces through which Claude can search and navigate code. The marketplace listing sums up the connector's purpose in one line: "Give Claude full enterprise-scale codebase context." That wording is the listing's own description of what the connector is for. The listing page also carries an "Add to Claude" link, which opens in a new tab.